**Two blocks with one shape: `scope` and `source` in effective spend limit rows**

The Anthropic Terraform provider, which is in public beta, includes a data source named `anthropic_beta_effective_spend_limits`. A data source is a Terraform object that reads information, and this one returns a read-only list called `items`. Each entry in that list is a row reporting an effective limit and spend for one period.

Every row carries a read-only `source` block, which is divided into seven variants. A variant here means a named nested object inside the block. The seven are `organization`, `organization_service`, `rbac_group`, `seat_tier`, `usage_tier`, `user` and `workspace`. The row's `scope` block offers exactly the same seven names, so a reader who has learned the list once knows it for both blocks.

The match goes one level deeper than the names. Whatever read-only attributes a variant has under `items.scope`, it also has under `items.source`, and a variant with no attributes in one block has none in the other. The nested schemas are mirror images of each other.

Two of the seven variants fall into the empty case. The schema lists no nested attributes for `organization` and none for `usage_tier`, and this holds in `items.scope` as well as in `items.source`. A configuration therefore has no documented field to read beneath `items.source.organization`, `items.scope.organization`, `items.source.usage_tier` or `items.scope.usage_tier`.

Because the provider is beta pre-release software, Anthropic warns that continued development may bring breaking changes that require updates to a configuration.